**Sticky routing: whose settings apply, and what a stream shows**

Sticky routing passes a conversation's later requests straight to the fallback model that answered earlier, as part of server-side fallback (beta) on the Claude API. Such a request runs with the settings of that model's own entry in the `fallbacks` field. With streaming, the choice of model is made before the stream opens. As a result, the `message_start` event carries the fallback model's name from the outset.